**`serviceIP`, `serverService`, and `serverEgressService`**

These three keys sit under `egress.gateway` in `cma-values.yaml` when self-hosted Claude Managed Agents on Kubernetes runs with `egress.mode` set to `gateway`. `serviceIP` is the address chosen for the egress gateway. The other two hold the Service names that `kubectl -n cma-server get svc` lists, shown here as a new install names them:

```yaml
egress:
  mode: gateway
  gateway:
    serviceIP: 34.118.224.53
    serverService: cma-server
    serverEgressService: cma-server-egress
    apiServerCIDRs:
      - 203.0.113.10/32
```

Leave the file's remaining `egress` values unchanged.